**Process Street task tools**

Six of the tools in the Process Street integration for Claude relate to tasks:

```
listTasks
getTask
assignTask
listTaskAssignees
listTasksByWorkflowRun
listWorkflowTasksByWorkflow
```

Four of the names start with `list`, one with `get` and one with `assign`. Two carry a "By" qualifier, one by workflow run and one by workflow. They are part of the set of 24 tools shown on the Process Street page of the Claude marketplace.